Generator-verifier, orchestrator-subagent, agent teams, message bus and shared state are the five coordination patterns that most multi-agent architectures follow, according to Anthropic's article "Building multi-agent systems: When and how to use them," dated January 23, 2026. A multi-agent system, as the article defines it, runs multiple LLM instances with separate conversation contexts, coordinated through code. The claim covers most architectures rather than every one.